Client SDKs are the category of Anthropic tooling that serves as general-purpose Messages API clients. Eight languages have one: Python, TypeScript, C#, Go, Java, PHP, Ruby, and Rust, with the Rust SDK still in beta. Their reach goes past the Messages API. They cover Claude Managed Agents, which runs agents in Anthropic's managed infrastructure, and they cover most of the Admin API. Admin API coverage is not complete.